A text-adventure game lets Claude act through tools, and the designer wants no more than one move per reply. He is deciding between the Messages API and Managed Agents.

Parallel tool use, where Claude calls several tools in one response, is on by default in the Messages API and can be turned off there. In Managed Agents it is always on. The Messages API therefore fits, with `disable_parallel_tool_use` set inside `tool_choice`, not at the top level. In Python:

```python
response = client.messages.create(
    model="claude-opus-5-6",
    max_tokens=1024,
    tools=tools,
    tool_choice={"type": "auto", "disable_parallel_tool_use": True},
    messages=messages,
)
```

Here `client` is an `Anthropic()` instance, and `tools` and `messages` hold the game's tool definitions and conversation. With the `auto` type, Claude Opus 5.6 calls at most one tool per response and can still answer in plain text.